**anthropicAws as a gateway upstream provider**

Claude Platform on AWS, identified as anthropicAws, was added as an upstream provider for the gateway in Claude Code 2.1.198 (July 1, 2026). The same gateway update changed failover handling: a model-not-found response now advanced the failover chain, moving the gateway along to the next entry in that chain.